Silent failure is the risk when one flag shared across an application, or a setting kept in a cache, decides whether refused Claude requests get retried on another model. If that value drifts, some request goes out uncovered and nothing raises an error. Should a safety classifier then decline it, no second model answers. The recommended remedy on Claude Platform is to set fallback on the request itself.